The backend of an amateur football league's scheduling app has to start Claude Managed Agents sessions. The agent and its sandbox were created with Terraform by a teammate, and the backend developer's message to him reads, "What values do I plug in?"

A session needs two IDs: the agent's and the environment's. The environment is the isolated cloud container in which the agent's tools run. With the Anthropic Terraform provider (in beta), both resources have an `id` attribute that the configuration can expose as outputs:

```hcl
output "agent_id" {
  value = anthropic_beta_agent.assistant.id
}

output "environment_id" {
  value = anthropic_beta_environment.sandbox.id
}
```

In these references, `assistant` and `sandbox` are the labels given to the `anthropic_beta_agent` and `anthropic_beta_environment` blocks in `main.tf`, so a configuration with other labels substitutes its own. The teammate adds the outputs, applies, and passes along `agent_id` and `environment_id`.